A growth lead at a project-tracking startup maps the path of a newcomer: find the connector in Claude, leave to make a username and password, then come back and connect. Each hop loses people.

With Claude as a sign-in option for the connector, signing up and connecting become one flow that ends back in Claude. The startup acquires users who sign up from inside Claude, and it reduces sign-up drop-off because newcomers use their Claude account instead of creating a separate login. It also reaches people where they already find connectors, such as the Connectors Directory or a suggestion in a chat. The same option works in the startup's own app or website, so users have one login everywhere.

The feature is in beta, requires a remote connector with a Verified listing, and is set up with an OAuth app in the Claude Console.